**I learned Java years ago, so this looks broken to me: the Claude API's `QuickStart.java` has no `public class QuickStart`. Was it cut off?**

The file is complete. It has four imports and then a `static void main()` method, with no class declaration around it. Output goes through `IO.println`. The quickstart requires JDK 25 or later, so check your version first.

```java
import com.anthropic.client.okhttp.AnthropicOkHttpClient;
import com.anthropic.models.messages.Message;
import com.anthropic.models.messages.MessageCreateParams;
import com.anthropic.models.messages.Model;

static void main() {
    var client = AnthropicOkHttpClient.fromEnv();
    var params = MessageCreateParams.builder()
        .model(Model.CLAUDE_OPUS_5_6)
        .maxTokens(1000)
        .addUserMessage("What causes thunder?")
        .build();

    Message message = client.messages().create(params);
    for (var block : message.content()) {
        block.text().ifPresent(textBlock -> IO.println(textBlock.text()));
    }
}
```

Only `AnthropicOkHttpClient` comes from `com.anthropic.client.okhttp`. The Anthropic Java SDK keeps the other three types in `com.anthropic.models.messages`. Save the file in your Java source directory, usually `src/main/java/`.